**`permission_policy` on custom tools in Bedrock agents**

`permission_policy` (`permissionPolicy` in Java and PHP, `PermissionPolicy` in C# and Go) should be set on at least one of an agent's custom tools in Claude Managed Agents on Amazon Bedrock (beta). The setting affects the shape of events. When no custom tool has a policy, `agent.custom_tool_use` events arrive without the `evaluated_permission` field (`evaluatedPermission` in Java and PHP, `EvaluatedPermission` in C# and Go).